An identifier's prefix shows where it belongs when deleting a Claude Tag Bundle Domain with the beta Claude API. A string beginning with `capp_` identifies a Bundle, so it goes after `bundles/` in the URL as `bundle_id`. A string beginning with `apr_` identifies a Bundle Domain, so it goes after `domains/` as `domain_id`. Those two strings are the path parameters of the Delete Bundle Domain method:

```
DELETE /v1/organizations/claude_tag/bundles/{bundle_id}/domains/{domain_id}
```